**Q: A connect token for our Claude Enterprise MCP tunnel leaked, and the CA has since been revoked. What order do I fix things in?**

Deploy the new connect token first. After that, follow the ordinary certificate authority (CA) replacement procedure for whatever you supplied at deployment: no certificate, your own CA and key, or a server certificate.

Skip the step that revokes the old CA, since yours is already revoked. Don't skip the token cleanup, though. If your procedure uses a setup token, an Owner still has to revoke it, and on Helm you still delete the `tunnel-setup` Secret.